# Decision guide: which way to change a tool runner's tools in the Anthropic TypeScript SDK

When an agent built on `BetaToolRunner`, the beta tool-execution loop in the Anthropic TypeScript SDK, needs a different set of tools mid-run, several routes exist. The right one depends on what is changing.

**An ordinary tool, with the prompt cache worth keeping.** Use `runner.addTools()` or `runner.removeTools()` with `betas: ['inline-tools-2026-09-15']`. These methods express the change as a message, so the `tools` parameter goes out unchanged from its first value on each request. Rewriting `tools` itself would instead miss the cache for all content sent so far.

**A tool whose change blocks you already write by hand.** If your code appends `tool_addition` or `tool_removal` blocks for a tool, keep doing that for it. Each tool should be managed by one mechanism: the runner's two methods or your own blocks, never both.

**A runnable toolset, such as a browser or computer toolset.** The two inline methods cannot add or remove these. Either construct a new runner, or use `setMessagesParams()` on a run created with `thread: false`.

**A full replacement of `tools` through `setMessagesParams()`.** Three limits apply. The route works only with `thread: false`, the setting that sends the whole history with every request in place of the default message thread. It misses the prompt cache. It also does not reverse earlier `addTools()` or `removeTools()` calls.

```ts
// Requires a runner created with thread: false
runner.setMessagesParams((prevParams) => ({
  ...prevParams,
  tools: newTools,
}));
```

In this snippet, `newTools` is your replacement array of tools.